An editor who has learned some Python wants to reword the instructions given to the model in Anthropic's claude-cookbooks summarization evaluation and add a check of her own. She opens the main configuration file, `promptfooconfig.yaml`, and finds that both things are pulled in from elsewhere.

In this setup for the Promptfoo evaluation tool, prompts are imported from the `prompts.py` file, and they are designed to test various aspects of language model performance. Test cases, which specify the inputs and expected outputs for the evaluations, are imported from `tests.yaml`. Her wording change therefore goes in `prompts.py` and her new check goes in `tests.yaml`. The separate test file is not mandatory: test cases can also be defined directly in `promptfooconfig.yaml`.